**Q: For Zoom Phone site endpoints, I assume I can request a plain scope like `phone:read:site` with nothing after it, the way some user scopes work. Right?**

No. According to the granular OAuth scopes reference in the Zoom plugin (part of Anthropic's `knowledge-work-plugins` repository), each endpoint in the Zoom Phone Sites group lists exactly two scopes: one ending in `:admin` and one ending in `:master`. Not one Sites endpoint has an unsuffixed form. To get phone site details, the listed options are:

```
phone:read:site:admin
phone:read:site:master
```

The same holds for creating, updating, deleting and listing sites, for site settings, and for a site's customized outbound caller ID numbers. Unsuffixed scopes such as `phone:read:user` do appear in the Zoom Phone Users group.